A TypeScript developer has been piecing together ideas about grouping and tool search for Model Context Protocol (MCP) servers from scattered chat threads. She wants one place where the experiments on this topic actually live.

That place is the GitHub repository of the MCP Progressive Disclosure Working Group, the group exploring how tools, resources, prompts and tasks might be organized beyond flat lists. The repository is the group's incubation space:

```
https://github.com/modelcontextprotocol/progressive-disclosure-wg
```

It houses experimental extensions for different approaches, and the group prefers GitHub Discussions on this repository over prolonged Discord threads. What she finds there is incubating work; protocol changes still go through the SEP process.